**Settings that stop the plugin list request**

`disableAutoUpdates`, `disableNonessentialTelemetry` and `userPluginMarketplacesEnabled` each control a request introduced by Claude Desktop v7.37095.0 (2026-11-24) in third-party (3P) deployments. That release changed local Code sessions to request Anthropic's plugin list from `api.anthropic.com` within ten minutes of starting. Setting `disableAutoUpdates` or `disableNonessentialTelemetry` to `true`, or `userPluginMarketplacesEnabled` to `false`, stops that request and automatic plugin updates.